Reviewing a pull request for a board-game retailer's catalog agents, a senior engineer finds two proposed addresses for the link in alert emails. One was copied from a browser bar, and the other points at a staging machine:

```text
https://cma.example.com/login
http://staging.example.com
```

Neither is a valid `console.url` on a self-hosted Claude Managed Agents server. This setting gives the address where people open the server's console, and risk detection alerts link to it. The first value fails because it ends in a path, `/login`, and the setting allows none. The second fails because unencrypted `http` works only for `localhost` or a loopback address, and a staging hostname is neither.

The engineer asks for `https` and a bare host in both environments' settings files:

```yaml
console:
  url: https://cma.example.com
```

Staging gets the same form, `https://staging.example.com`.